# Spot the error: a migration draft to correct

A developer wants to run a desktop agent on Claude Opus 5.6 through the Claude API's computer use tool and submits this draft. Find five problems.

Headers: `anthropic-beta: computer-use-2025-11-24` and the `fine-grained-tool-streaming-2025-05-14` beta header.

```json
{
  "type": "computer_toolset_20260801",
  "name": "computer",
  "display_width_px": 1024,
  "display_height_px": 768,
  "defer_loading": true
}
```

Plan: "Switch the model first with `computer_20251124`, then upgrade piece by piece. The loop runs the first `tool_use` block of each response."

## Corrections

1. **Order of work.** Claude Opus 5.6 accepts the toolset but not `computer_20251124`, so the upgrade comes first and all its changes are made together. The old integration may stay as it is only on models listed for its version.
2. **Leftover computer use settings.** Toolset requests carry neither `computer-use-2025-11-24` nor `computer-use-2025-01-24`. The entry must lose `name`, `display_width_px` and `display_height_px`, which the toolset rejects, as it does `display_number` and `enable_zoom`.
3. **Streaming header.** Combined with the toolset it returns a 400 error. Each user-defined tool that needs fine-grained streaming gets `eager_input_streaming: true` instead. A tool without the field loses the feature silently.
4. **`defer_loading`.** It belongs inside `configs`, set identically on every enabled member (a member is one action, such as `screenshot`).
5. **The loop.** One response can hold several `tool_use` blocks. The application runs them in order, stops when one fails, and replies to each remaining block with `Not executed: an earlier computer action in this turn failed.` Until batches are supported, the tool parameters can restrict Claude to one action per turn.